**Q: An AI vendor says it does safety monitoring. What should I ask next, according to Salesforce's Meir Amiel?**

Ask how the monitoring is built. Amiel, Salesforce's President and Chief Trust and Infrastructure Officer, put it this way in an interview Anthropic published on December 18, 2026: "Safety monitoring matters, but how you build it matters just as much." He listed five questions for security leaders: what data is being analyzed, who can access it, what gets retained, what comes out of that review, and where those signals ultimately live. Amiel said the goal should be to strengthen safeguards without giving up the privacy and control enterprises expect.